An engineering manager wants to compare her Claude Code habits month by month. She has been renaming each `/insights` report by hand, afraid that the next run will replace it.

The renaming is unnecessary for that purpose. Claude Code writes the newest `/insights` report, an HTML analysis of recent sessions, to this path:

```text
~/.claude/usage-data/report.html
```

It also stores a timestamped copy of every run in the same directory, so earlier reports aren't overwritten. Deletion is the thing to watch. Reports follow the same cleanup schedule as other session data: at startup, Claude Code removes files older than the `cleanupPeriodDays` setting, which defaults to 30 days. With that default, a report from two months ago will be gone, so a longer comparison depends on her `cleanupPeriodDays` value.